Developers who put a Bedrock project ID into the Anthropic SDK's workspace ID argument haven't named the project, and a request with no project can be served without Enterprise Frontier Safeguards (EFS) and without an error. For Claude on Amazon Bedrock, the SDK (latest version, plus its Bedrock package) has a `bedrock-runtime` client that makes an `InvokeModel` call underneath. That API expects the end customer's project ID in a header named `X-Amzn-Bedrock-ProjectIdentifier`, which the Python SDK sends through `extra_headers`:

```python
message = client.messages.create(
    model="us.anthropic.claude-fable-5-2",
    max_tokens=128,
    messages=[{"role": "user", "content": "Hello"}],
    user_profile_id="uprof_011CZkZCu8hGbp5mYRQgUmz9",
    extra_headers={"X-Amzn-Bedrock-ProjectIdentifier": "proj_abc123def456"},
)
```